An on-call engineer at a used-bike price checker sees a session sitting `idle` after a `session.error`. One of the web settings that used to be accepted has become invalid. The engineer's first idea is to resend the customer's question and hope.

That leaves the bad setting in place. A Claude Managed Agents session re-checks its `web_search` and `web_fetch` config when it first initializes the tool, and after a failed check it stops without retrying. Recovery takes three steps:

1. Correct the setting with a session tools update, which changes the tool configuration of the existing session. An update that supplies `tools` is validated, and a rule violation returns a 400 `invalid_request_error`.
2. Apply the same correction to the agent, so that new sessions get the fix.
3. Send a new `user.message` to the session.

Skipping the second step leaves new sessions starting from the uncorrected agent.